What did the caller send if the Claude API replied with the `400` body below?

```json
{
  "type": "error",
  "error": {
    "type": "invalid_request_error",
    "message": "Unexpected value(s) `invalid-beta-name` for the `anthropic-beta` header. Please consult our documentation at platform.claude.com/docs or try again without the header."
  },
  "request_id": "req_011CcnGfC9fELffo2EALu4Wd"
}
```

The wording points to the header used to opt in to experimental features, and it quotes the string that the API would not accept. Working back from those two clues, the request carried this line:

```http
anthropic-beta: invalid-beta-name
```